**Q: I'm writing a raw HTTP client for listing Managed Agents deployment runs. Which Anthropic-specific headers does that call take?**

The Claude API's beta endpoint `GET /v1/deployment_runs` accepts three optional headers: `anthropic-version` (a string), `anthropic-beta` (an array of beta values) and `anthropic-workspace-id` (a string). A typical request to `api.anthropic.com` sends the first two along with an `Authorization` header that carries the API key:

```bash
curl https://api.anthropic.com/v1/deployment_runs \
    -H 'anthropic-version: 2026-10-21' \
    -H 'anthropic-beta: managed-agents-2026-04-01' \
    -H "Authorization: Bearer $ANTHROPIC_API_KEY"
```

The third one appears, for example, in a request through Claude Platform on AWS, where the call is signed with SigV4 and adds `-H "anthropic-workspace-id: $ANTHROPIC_AWS_WORKSPACE_ID"`.